# Anatomy of a Receipts report

Receipts, an Anthropic plugin for Claude Code, builds a personal impact report from a user's session transcripts. The report is organized in three parts.

The first part, "What you shipped", counts output: files and lines touched, the commits carrying that work, and the pull requests (PRs) opened. The second, "By project", lists sessions, active days and each project's share of the user's usage. The third, "Framing for a manager", explains how to present the first two parts without overclaiming.

Two rules in the by-project part handle work that has no repository behind it. Work done outside a repo is named for its directory. Sessions that touched no files at all, such as web searches, chat tools and dashboards, are gathered into a row labeled *Research & investigation (no project)*. According to the plugin's README, that row is the biggest one for a lot of people.

Three things are left out of the report on purpose: dollar figures, "hours saved", and a breakdown of spend by activity. The README's reasoning is that each of these "would be a guess dressed up as a measurement, and one bad number discredits the rest of the page." What stays in the report is meant to survive someone pushing back on it.